**Is an uploaded file covered by zero data retention?**

*I assumed every Claude Platform feature qualifies for zero data retention. Does that include files I upload and reference by ID?*

It does not. The Files API, the feature that holds your uploads in Anthropic's storage and returns a `file_id` for each one, is not eligible for zero data retention (ZDR). The feature follows a create-once, use-many-times approach, and a file stays stored after the request that uses it ends. It is retained until you explicitly delete it or until it reaches its configured expiration. The "not eligible" ZDR status applies to the `/v1/files` endpoint. To remove a file you no longer need, use the delete operation, which is free.